Listing the software installed on an organization's devices, narrowing the list by user, department or location, and looking into particular version details are all handled with ZDX (digital experience) data in the Zscaler plugin for Claude. The skill for these steps is `zdx-audit-software-inventory`. For compliance and vulnerability assessment, the plugin has a slash command that audits the inventory across devices from ZDX data, named `/audit-software`.